**Can I have Claude look at pictures as part of a batch job? I've got a JPEG and can't figure out where it goes in the request.**

Yes. In a Message Batches API request, the image goes in the user message within `params`. Make `content` a list: an `image` block whose `source` holds the base64-encoded file, then a `text` block with your question. In Python, where `base64_string` is the encoded JPEG:

```python
{
    "custom_id": "image-analysis",
    "params": {
        "model": "claude-sonnet-5-5",
        "max_tokens": 1024,
        "messages": [{
            "role": "user",
            "content": [
                {"type": "image", "source": {"type": "base64", "media_type": "image/jpeg", "data": base64_string}},
                {"type": "text", "text": "Describe this mountain landscape."},
            ],
        }],
    },
}
```

Add that object to the list passed to `client.beta.messages.batches.create(requests=batch_requests)`.